**Q: I lead a small product team and I'd always assumed Mobbin was a niche tool meant only for professional designers. Is that right?**

That is not how Mobbin is presented. According to its listing in the Claude marketplace, Mobbin, a platform of UI (user interface) and UX (user experience) design references, serves millions of users across the world, and the listing names two groups: product builders and designers. The audience is therefore described as both large and broader than designers alone. In the listing's words, the platform serves them "to help them design better digital experiences." The figure of millions is the listing's claim, and it is given in those round terms rather than as an exact count.